A consultant inherits a logistics client's assistant, built from several specialist agents, each with pages of instructions. He asks what is actually worth looking for in all that text before the agents are combined.

The audit step (Step 0) of Anthropic's single-agent-loop-kit gives Claude four things to note in each prompt, the router's included:

1. Rules that are really hard limits, which belong in a tool, where they can be enforced.
2. Persona and tone instructions, since the main prompt owns voice.
3. Instructions about other agents, such as "ask the router to call X first".
4. Rules that different teams added to the router prompt, and any that contradict each other.

The router is the component that sits in front of the specialist subagents. The four kinds of notes go under "Prompt notes" in the plan, ready for the step that folds subagents into the main agent.